A single skill or subagent in Claude Code can work at a different intensity from the rest of the session. The override is tied to that one component and is in force while it runs. To set it up, open the skill's or subagent's markdown file and add a level to the frontmatter, its leading metadata block, under the key `effort`. For example:

```yaml
effort: high
```